Skill authors, eval owners and agent operators are examples of new roles that leading investment firms add as people work with AI agents. (A skill is a set of instructions for Claude; an eval is a scored test of agent work.) The same firms also broaden roles that already exist and reconsider how junior staff learn the job. In Anthropic's guide "The AI investment firm," these changes make up the practice called "redesign roles for human-agent work."